An IT director at a university is drawing a diagram for a committee. Two vendors' names appear on a platform the staff want to adopt, and the committee asks which company does which job.

Tines 3B, an enterprise AI platform listed on the Claude Marketplace, divides the work in two. Claude powers the intelligent applications, agents and workflows that teams build. Tines provides the infrastructure and controls that IT and Security teams need to support that software at scale. The director can put the AI behind the apps, agents and workflows in a box labeled Claude. The box labeled Tines holds the infrastructure the software runs on and the controls that her department and the security team would use.